A moving company's Claude agent books crews and updates customer files. It never pays anyone, so the developer skipped Anthropic's "Payments, account numbers, and financial records" block. Job notes, though, sometimes repeat a customer's whole card number.

Anthropic recommends that system prompt block for agents handling payments, account numbers or figures other people rely on, and also for agents that only handle customer records. For those, the opening three sentences apply:

```text
Do not copy full account numbers, full card numbers or full government ID numbers into files, messages or notes unless the task needs them in full. Check who will read the result before you include any of these. Use the last four digits where a reference is enough.
```

Under them, a job note would say "card ending 4821." The developer copies the block word for word and tries it on real bookings, since it guides rather than enforces and can alter ordinary work.